**Which paths `vN/change.patch` should reference**

`vN/change.patch` is the record of what changed in round `vN` of the `/claude-api hillclimb` loop for a Claude-powered app. The full report viewer also renders it in the diff drawer, which opens when a variant row is clicked in the Summary tab. For both uses, the patch is cut against the user's real source paths and not against a scratch copy under `.claude/hillclimb/`, so that each hunk reads as an edit that applies directly to the repo. If the loop iterates on a temporary copy, the diff targets the original file instead.